**Is there a way to add Apify to Claude, or do I have to wire it up on my own?**

Apify has a listing as a plugin in the Claude marketplace on claude.com, and the listing page carries an "Add to Claude" button for adding it. The page, found at claude.com/marketplace/plugins/apify-773fbb, sums up the plugin in one line: "Extract data from any website with thousands of tools." Those tools are what Apify calls Actors, which its listing describes as tools for web scraping, crawling, data extraction and web automation.